**Finding the telemetry destinations that apply to specific workspaces**

A team that cares about only a few workspaces does not need the organization's full list of telemetry destinations. The Claude API can return just the destinations covering one or more of the workspaces that the team names, so covering a single listed workspace is enough for a destination to appear. Up to 100 workspace IDs (`wrkspc_...`) fit in one request. They go in the optional `workspace_ids[]` query parameter of the beta endpoint `GET /v1/organizations/telemetry_destinations`.